Nobody can be invited as an `admin` through the Claude API, since that role is not assignable by API. In a Console or API organization, an invited person can instead be given `billing`, `claude_code_user`, `developer`, or `user`. Other organization types have a different list. The chosen value goes in the required `role` body parameter of the beta Create Invite endpoint, `POST /v1/organizations/invites`.